**Is there something to extract or compute?**

A Claude API application that totals columns from large tables or pulls values out of PDFs has work that a sandbox can do, and its costs point to the Files API plus code execution. An application with no extraction or computation to perform should skip that route, since the sandbox would contribute extra tokens and nothing else. Where the expensive content in context is images, the fix is simpler: downscale each one to what the task requires.